Anthropic's article "Building agents: When to fold subagents into your main agent loop" says subagents still have their place, including at the research frontier, and names three conditions for using them. The first is a single agent loop that hits measurable performance degradation from context bloat. The second is a set of tasks that need to run in parallel with fresh context windows that can be discarded once each task is done. The third is a single agent that struggles to select appropriate tools or a system prompt with conflicting instructions.